**Q: Who is Michele Catasta?**

A: He is the President & Head of AI at Replit, where people build software from an idea using natural language. Anthropic's Problem Solvers page, a collection of conversations with people building on Claude, traces his path from age 16, when he set out to make software open to everyone. A decade of research at Stanford and Google followed, spent training state-of-the-art models in service of that goal. He then joined Replit, where Anthropic describes him as "a pioneer in agentic building."